**Focus-based entry and reference-based entry in web forms**

A web form can be filled through the keyboard focus or through an element reference when Claude works with the browser use tool (`browser_toolset_20260801`). Characters sent to whatever has focus, exactly as written in `text`, come from `type`. Setting a referenced element's value directly is the other route, and it suits controls beyond text boxes: a `boolean` for a checkbox, an option's visible text or its value for a select, and a `string` or `number` where those fit. The member for that direct assignment is `form_input`, and the input is named `value`.